**When an enforcement reading can't be taken at face value**

Claude Platform reports Anthropic's restrictions and bans on an end customer through two fields of that customer's user profile (the record with a `uprof_` ID): `enforcement_status`, a one-value summary, and `enforcement_actions`, the list of open actions. Four situations change how those fields should be read.

*The fields are absent.* If the request's `anthropic-beta` header contains `user-profiles-2026-09-04` or any earlier user profiles beta, the response omits both fields, and filtering a list with `enforcement_status[]` returns a `400`. That beta should come out of the header while other betas stay in. The header may not be hand-written: some releases of the beta namespace in the SDKs and the CLI insert a user profiles beta themselves. In Python the remedy is `client.user_profiles` in place of `client.beta.user_profiles`, and on the CLI it is `ant user-profiles` in place of `ant beta:user-profiles`.

*The value is new.* Anthropic can add values. An unrecognized `enforcement_status` is handled as `restricted`. Inside `enforcement_actions`, an unfamiliar `type` is handled as `restriction`, an unfamiliar `reason` as `unspecified`, and an unfamiliar `action` as `null`.

*The timestamp hasn't moved.* Changes to the two enforcement fields don't reliably update `updated_at`, so an old timestamp says nothing about enforcement. A change is found by comparing both fields with the values read the previous time.

*The deployment is Claude Platform on AWS.* A user profile there might display an open action, or it might display `unrestricted` and an empty `enforcement_actions` while a restriction or ban is open. Code on that platform shouldn't depend on these fields to report actions.